Boat owners ask a marina's agent whether a slip fits their vessel. Claude requests the slip record, and then the program goes quiet, because nothing runs the lookup or reports back. The agent needs a tool loop. In Python on the Claude API, with `claude-opus-5-6` and adaptive thinking, it looks like this, where `send()` makes one request and `RECORDS` is the marina's data:

```python
while True:
    response = send()
    messages.append({"role": "assistant", "content": response.content})
    if response.stop_reason != "tool_use":
        break
    results = [
        {
            "type": "tool_result",
            "tool_use_id": block.id,
            "content": RECORDS.get(str(block.input["id"]), "Not found"),
        }
        for block in response.content
        if block.type == "tool_use"
    ]
    messages.append({"role": "user", "content": results})
```

The whole response, thinking blocks included, is stored before any result. All results then travel in one user message, each matched to its call by `tool_use_id`. Edited or rebuilt thinking blocks would draw a 400 error.